"Raise the headline metric" is one of four goals for an eval hill-climb, the run, read, change and re-run loop used to improve a Claude-powered app. It aims the loop at the eval's main score and tries to push that score up. The option is recommended under a specific condition: the eval is new and the score has obvious room to grow. The three alternatives are cutting cost per request, cutting latency, and moving to another model while recovering the metric there.